**Requesting a sector overview without naming an industry**

A sector overview report needs an industry as its subject, and a user may start one in Anthropic's equity-research plugin without naming any. For that case the instruction to Claude is to ask the user which industry to cover; if a sector was passed as the argument, Claude is told to work with it. This rule is the final line of the sector slash command, found in `commands/sector.md` of the equity-research plugin in the repository anthropics/financial-services:

```
If a sector is provided, use it. Otherwise ask the user which industry to cover.
```